**Design note: which prompts belong in our MCP server**

*Context.* Our Python Model Context Protocol (MCP) server works with documents, and we want it to offer MCP prompts, meaning sets of messages that a client requests from the server. This note records the criteria and the process for adding one.

*Criteria.* Three qualities are expected of any prompt that an MCP server defines. It should be high quality, it should be well-tested, and it should be relevant to the server's overall purpose. A prompt that rewrites a document in Markdown fits a document server on the third point, and it still has to satisfy the first two.

*Process.*

1. Write a prompt that relates to what the server is for, and evaluate it.
2. Define it in the server with the `@mcp.prompt` decorator. Our first candidate is a prompt named "format", implemented by a `format_document` function that rewrites a document in Markdown.
3. Leave the timing to the client, which can request the prompt at any time.
4. Have the client provide arguments with its request. They arrive at the prompt function as keyword arguments.
5. Use those arguments inside the function to customize the prompt's content.

*Rationale for defining prompts in the server.* MCP prompts are parameterized, so a single "format" definition can serve whichever document a caller names in its `doc_id` argument. They are also reusable and can be shared among different clients and use cases. Each prompt added in this way widens the range of tasks that the server supports, making it more versatile.